**`text` blocks are all that the sample async loop prints**

`text` blocks are the only part of a response that the sample Python async tool loop prints. That loop, for the Claude Messages API, is based on the docs tutorial "Build an async tool loop". Text from Claude can also come back as a `thinking` block, and the user isn't shown such text. The limit applies to display only: the loop stores each response's whole `content` in `messages`, thinking blocks included.